Finding out which groups of agents work together in production, which baseline tasks exercised each full group, and whether those tasks pass takes a traces file and the baseline results. A team with no trace export can still proceed: Claude derives the chains from the router's rules and from prompts that mention other agents, and labels them as inferred. When traces exist, Anthropic's single-agent-loop-kit does the job with `chain_coverage.py`:

```bash
python3 <skill folder>/scripts/chain_coverage.py <traces file> .claude/hillclimb/<flow> baseline --exclude <router>
```